A business student has finally arranged a scatter plot that shows an outlier pulling a regression line, on an interactive canvas that Claude built in a Claude.ai conversation. He wants a picture of it in his revision notes, and he also wants to drag the points again before the final exam. So far he has been photographing his laptop screen with his phone.

Hovering over the visual shows options that cover both needs. Copy as image lets him drop the visual into his notes. Save as Artifact keeps the canvas interactive for later, so he can come back and move the points again. The choice follows from the purpose: copy as image for the notes, Save as Artifact for further hands-on practice.